# How Claude for M365 decides whose conversations to show

Claude for M365, the Claude add-in for Excel, PowerPoint, Word, and Outlook, saves chat history in browser storage on the user's device. Installs that read the same store do not automatically show the same history. Every conversation carries three keys: a user identity, an organization, and the Office app where it began. The history list displays a conversation only when all three match the current session.

The user identity depends on the sign-in. With a Claude account sign-in, the account itself is the identity, and this holds for deployments managed from the Enterprise Admin Console. Other third-party platform deployments have no Claude account, so the add-in reads the Microsoft Entra ID sign-in that Office already holds and takes a one-way hash of the directory object ID. The resulting key reveals nothing readable about the person. It is identical for that user on every device, and usage events include it.

Office does not always deliver that sign-in. Builds lacking nested app authentication support cannot supply it, and other builds sometimes fail to. The add-in then reuses the hash it stored in local storage when Office last supplied the sign-in. If Office has not supplied it since that local storage was created, the add-in falls back to a per-installation identifier in local storage: the random device identifier that model requests, feature-flag requests, and usage events also carry.

Conversations saved under this fallback belong to the installation rather than to the directory account. When Office later supplies the Entra ID sign-in, they drop out of the list. They stay on disk, and the add-in does not transfer them to the Entra ID identity.